Anthropic's customer story on Netomi, a software company that uses the Claude Platform, gives two headline results. The first is sub-second adaptation of the digital experience to each customer's activity as they browse. The second concerns cost: adapting a full website in real time takes less than 10% of the cost of running every interaction through a frontier model live. The story covers ADX Studio, Netomi's Agentic Digital Experience product.